The content of a Claude API stream's `thinking_delta` events reflects the `display` value that was requested. A single thinking title in every event with text corresponds to `"titles"`. Text inside progress update blocks, alongside empty strings in reasoning blocks, corresponds to `"updates"`. An empty string in at least one event is what `"omitted"` sends. Summary text comes from `"summarized"`, and on some models it appears only once the reasoning is over:

```sse
event: content_block_delta
data: {"type":"content_block_delta","index":0,"delta":{"type":"thinking_delta","thinking":"Compare both orders, then add tax."}}
```